The `code-migration` skill is defined in `skill/SKILL.md` of Anthropic's GitHub repository `anthropics/code-migration-kit-with-claude-code`, the Claude Code Migration Kit. It has Claude orchestrate a large-scale language migration through a six-step process: create the map and the rules, stress-test the rules, translate everything, compile, run it, match behavior. The kit's README describes the repository as reference code that accompanies a blog post and is not actively maintained.